"Show me a gift pyramid for $3M," typed Leila, a fundraising consultant, into the Claude app. The result listed tiers and gift counts, much like the spreadsheet she already knows how to build, and said little about whether her client has enough donors in the pipeline.

The wording made the difference. A plain request for a gift pyramid, the tiered breakdown of a campaign goal, tends to produce the tiers without the pipeline reality check. Asking for the "qualified prospects I'd realistically need" is what surfaces the 3-to-1 math, about three qualified prospects behind each gift. Leila can rewrite her prompt this way: "Show me the gift pyramid for a $3M campaign, meaning how many donors at each tier and how many qualified prospects I'd realistically need behind each one."